**I left `version` off my custom skill reference in Claude Managed Agents, figuring that locks in whichever version I tested. Right?**

It doesn't. An omitted `version` defaults to `"latest"`. Pinning an agent to one version means setting `version` to a specific version number in the skill reference.

The Skills API helps you choose: `GET /v1/skills/{id}/versions` lists the skill's versions, and `GET /v1/skills/{id}/versions/{version}` fetches one. In this TypeScript SDK example, `pinnedVersion` is your own variable holding the version number you picked:

```ts
const agent = await client.beta.agents.create(
  {
    name: "Financial Agent",
    model: "claude-opus-5-6",
    system: "You are a financial analysis agent.",
    skills: [
      { type: "custom", skill_id: "skill_abc123", version: pinnedVersion },
    ],
  }
);
```

The same default applies to Anthropic skills such as `"xlsx"`, where `version` is also optional.